**Stopping the tunnel stack: timing in a compromise**

Stopping the tunnel stack is the engineer's step that follows archiving in a Claude Enterprise MCP tunnel compromise response. Run the stop commands as soon as the Owner has archived the tunnel, and not before. The order matters because, if your stack stops first, an attacker's tunnel client could be the only one connected. The stop commands cut open calls, on Helm and Docker Compose installs alike.